**Q: I've been setting up hooks from the claude-automation-recommender suggestions. Allowed tools go in `CLAUDE.md`, don't they?**

They don't. The claude-automation-recommender skill in the claude-code-setup plugin, under the heading "Permissions for Hooks", says to configure allowed tools in `.claude/settings.json`. They are listed in an `allow` array inside a `permissions` object:

```json
{
  "permissions": {
    "allow": ["Edit", "Write", "Bash(npm test:*)", "Bash(git commit:*)"]
  }
}
```

This example allows the Edit and Write tools along with two Bash patterns, `Bash(npm test:*)` and `Bash(git commit:*)`. The skill's report template names that same file, `.claude/settings.json`, as the place where hooks themselves go.